**Q: I maintain one helper that updates telemetry destinations, and it has to work against the Claude API directly, on AWS and on Google Cloud. I've been assuming each cloud wants its own version header. Which headers can I share?**

Two headers are common to all three. Anthropic's examples for the beta Update a Telemetry Destination operation on Claude Platform on AWS and on Google Cloud (Anthropic managed) send a JSON body with the same pair as the direct Claude API example:

```bash
-H 'Content-Type: application/json' \
-H 'anthropic-version: 2026-10-21'
```

So the version value is `2026-10-21` in each example, with no cloud-specific variant. Your helper needs to branch on the base URL and the authentication: an Anthropic API key for `api.anthropic.com`, SigV4 signing plus the `x-amz-security-token` and `anthropic-workspace-id` headers for AWS, and a `gcloud` access token for Google Cloud.